The lead agent in a Claude Managed Agents (beta) specialist team acts as verifier as well as coordinator. A reviewer subagent's finding is a claim to be tested: the lead compares it with the code before doing anything about it. The lead then makes the fix and asks the test-writer subagent to run the tests again. Two jobs are never delegated in this pattern, namely the design decisions and the final summary.